`tool_addition` pairs with `defer_loading: true` to bring a late-arriving tool into a running Claude API conversation. On the turn an MCP server, a plugin or a newly granted permission makes the tool usable, the application appends its definition to `tools` as deferred, then appends a `role: "system"` message holding the `tool_addition` block after a user message. The block requires beta `mid-conversation-tool-changes-2026-07-01`. Done this way, the change leaves earlier `thinking` blocks valid on preserved-thinking models like Claude Fable 5.2 and Claude Haiku 5.5, which check those blocks against the conversation that produced them.